An account executive reports that Claude now only writes down what is said on calls with prospects, where it used to respond. The workspace administrator wants to confirm whether an organization-wide ceiling was lowered.

The Claude Compliance API shows this through `GET /v1/compliance/activities`. A `ClaudeOrganizationSettingsUpdated` activity lists changed settings in `updates`, and the type `claude_meetings_guest_call_limit` records a change to the most Claude may do in meetings with other external guests. The levels are `"answers"` (answer), `"asks_first"` (answer once a member approves it) and `"only_transcribes"` (only transcribe). `"unspecified"` and null can also appear.

```json
{
  "type": "claude_meetings_guest_call_limit",
  "previous_value": "answers",
  "current_value": "only_transcribes"
}
```

An entry like this would match the executive's report. Had `previous_value` been null, the organization would not have set the limit before, and the default applied.